Priya has just taken over administration of Claude Tag for a logistics company. She wants to script the setup instead of repeating it by hand, and her first question is where the settings live.

In Anthropic's beta organization API, the object she needs is a Bundle, managed under this path:

```
/v1/organizations/claude_tag/bundles
```

A Bundle has a name, a description and instructions. What it grants is handled through separate endpoints beneath the Bundle's own path:

```
/v1/organizations/claude_tag/bundles/{bundle_id}/plugins
/v1/organizations/claude_tag/bundles/{bundle_id}/repositories
/v1/organizations/claude_tag/bundles/{bundle_id}/credentials
/v1/organizations/claude_tag/bundles/{bundle_id}/domains
```

Her script therefore makes one call to set the name, description or instructions, and other calls for the Plugins, the GitHub repositories, the credentials and the domains.